Checking a Zoom Team Chat webhook in Node.js means signing a message with the secret token held in the `ZOOM_VERIFICATION_TOKEN` environment variable. The message combines the timestamp header with the stringified request body, and Node's `crypto` module produces the digest:

```javascript
const message = `v0:${timestamp}:${JSON.stringify(req.body)}`;
const expectedSignature = crypto
  .createHmac('sha256', secretToken)
  .update(message)
  .digest('hex');
```

Two errors can be thrown: 'Missing signature headers' when the signature or timestamp header is absent, and 'Invalid webhook signature' when the values differ. The Zoom plugin for Claude wraps this logic in a function named `verifyZoomWebhookSignature(req)`.